**Do I have to work out the session ID myself in an `--on-work` script, or is it handed to me?**

It's handed to you. When `ant beta:worker poll --on-work` calls your spawn script for Claude Managed Agents (beta), the poller sets four environment variables:

- `ANTHROPIC_WORK_ID`
- `ANTHROPIC_ENVIRONMENT_ID`
- `ANTHROPIC_SESSION_ID`
- `ANTHROPIC_ENVIRONMENT_KEY`

`ANTHROPIC_BASE_URL` isn't one of them. Your script sees it only if you set it on the poller's host.

Treat `ANTHROPIC_ENVIRONMENT_KEY` with care. It gives access to every session in the environment, so keep it on the host and out of the sandbox that the script launches.